**Getting values my program can use out of messy text**

*Hobby coder here! I get order confirmation emails written in ordinary sentences, and I'd love my script to end up with things like an order number and a total. What should I look for in the Claude API?*

Look for structured outputs. The feature exists to turn unstructured text into fields that code can read. You describe the fields in a JSON schema, for instance a string for the order number and a number for the total, and send that schema with the request that carries the email text. Claude's response then follows the schema.

In the Anthropic Python SDK, you can write the shape as a Pydantic model, pass it to `client.messages.parse()` as `output_format`, and read the fields from `response.parsed_output`.